A cluster operator at a car-rental company runs self-hosted Claude Managed Agents on Kubernetes. The corporate mail relay presents a certificate from the company's private certificate authority, and the server must trust that certificate to send alerts over STARTTLS.

She checks whether `server.trustedCA.configMapName` is set in the values. If it is, she adds the certificate to the `ca.pem` in that ConfigMap. Adding to the existing file matters because other connections can use it.

If the value isn't set, she creates a ConfigMap from her `ca.pem` file:

```bash
kubectl -n cma-server create configmap cma-trusted-ca --from-file=ca.pem
```

She then sets `server.trustedCA.configMapName` to `cma-trusted-ca`. In both cases she finishes by restarting the server, using the Kubernetes procedure for applying a change to the settings file.